`/claude-for-msft-365-install:manifest` is a command in the claude-for-msft-365-install plugin, which lives in Anthropic's anthropics/financial-services repository on GitHub. It generates the manifest XML for the Claude Office add-in with an organization's cloud configuration baked in. The work is done by the script `scripts/build-manifest.mjs`, which fetches the canonical manifest and then appends the organization's settings to the add-in's taskpane URL.

```
/claude-for-msft-365-install:manifest
```